An issue-tracking tool asks a session to summarize open issues and wants that request to appear under its own `summarize_issues` span in OpenTelemetry. With the Anthropic TypeScript SDK, the tool opens the span and, within the callback, awaits the send of a `user.message` event that has a `text` content block. The method is the beta call `client.beta.sessions.events.send`.

```typescript
import { trace } from "@opentelemetry/api";

await trace.getTracer("my-service").startActiveSpan("summarize_issues", async (span) => {
  try {
    await client.beta.sessions.events.send(session.id, {
      events: [
        { type: "user.message", content: [{ type: "text", text: "Summarize the open issues" }] },
      ],
    });
  } finally {
    span.end();
  }
});
```

`session` is a session that already exists.